A freelance technical writer picks a model in Claude Code and finds that it needs paid credits she has run out of. Later the same day she wants to attach a Word document to an artifact she is building.

Claude Code 2.1.323 changed both situations. When a model needs usage credits that are turned off or used up, Claude Code now shows an options menu with three choices: stop, switch to usage credits, or upgrade. She chooses among them from that menu.

For the document, the same release added `.docx` support to Artifact tool asset uploads. On 2.1.323 or later, her `.docx` file can be uploaded as an asset through the Artifact tool.